Everything in one column named `id` is how a developer at a parcel locker company first logged the calls that Anthropic makes to her approval service. Now she can't tell one call from one chat or one organization.

A prompt frame from Inference hooks (Claude Enterprise organizations only), the body sent before inference starts, has three opaque identifiers at different scopes:

- `request_id` (string) identifies the frame and equals the `webhook-id` header.
- `session_id` (string or null) identifies the conversation, when one exists.
- `tenant_id` (string or null) identifies the organization that the request belongs to.

Three columns fit, two of them nullable. Her AI security server, the service that returns verdicts, must not parse `session_id`. For Claude Code, that value is a best-effort session identifier asserted by the client.